Kenji is indexing his firm's sublease agreements so that Claude can pick the relevant one for a question. His first plan was to send every page of every agreement for a thorough summary. Summary Indexed Documents, a document-level Retrieval-Augmented Generation (RAG) approach in the Claude Cookbook guide "Summarization with Claude" (August 7, 2024), does less at this stage. In its document summarization step, only a subset of each document's text is queried and quickly summarized, because the initial ranking does not need much information. The Python example passes just the start of each document, held in `content`, into its prompt for `claude-sonnet-5-5`:

```python
prompt = f"""
Sublease agreement text:
{content[:2000]}...
Summary:
"""
```

This excerpt is the end of a longer prompt that lists the sections to cover. One constraint follows: all the resulting summaries must fit within the language model's context window.